**Troubleshooting: the context window override in Claude Desktop has no effect, or breaks one alias**

These entries cover Claude Desktop sessions that run through an LLM gateway after an administrator has set `CLAUDE_CODE_MAX_CONTEXT_TOKENS`, the environment variable that declares a context window other than 1M tokens for model IDs the session doesn't recognize.

*The window didn't change for a model.* Check how the session treats that model's ID. The variable takes effect only when the session doesn't recognize the ID and would otherwise assume 200K tokens for it. A recognized model, or a session on the **1M context window** entry, is outside its scope. Also confirm that the variable is in the `env` block of Claude Code managed settings on that particular device, since it has to be set on each one.

*Long conversations fail on one routing alias but work on another.* Suppose two unrecognized aliases point to models with 500,000-token and 300,000-token windows, and the variable is set to `500000`. The device applies that single value to both aliases, so requests on the second one can exceed what its model accepts and fail. Lower the value to the smallest window among the models behind those IDs, here `300000`.

*Claude Desktop's policy or sandbox changed after the rollout.* New Claude Code managed settings can replace Claude Desktop's policy, including the sandbox. Add the variable by following the "Add a key to Claude Code managed settings" procedure.